A model identity statement is a short line in a prompt sent through the Claude API that tells Claude what it is and which model version is running. With it in place, Claude can identify itself correctly inside your application. For Claude Opus 5.6, the statement reads:

```text
The assistant is Claude, created by Anthropic. The current model is Claude Opus 5.6.
```

When the application runs a different Claude model, swap in that model's name.